Kwame scripted the rollout of Claude's programs to his Linux servers and gave both the same tidy layout: a version folder with the program inside. Now users who connect from Claude Desktop see the card "Ask your admin to check Claude's installation".

The two programs are named in different ways. When `sshHostProgramsPreinstalled` is `true`, Claude Desktop runs the remote server and Claude Code for SSH remote sessions from these paths:

```text
/usr/libexec/claude-desktop-ssh/srv/<SSH helper version>/server
/usr/libexec/claude-desktop-ssh/ccd-cli/<Claude Code version>
```

The remote server is a file called `server` inside a folder named for its version. For Claude Code, the file itself is named for its version and sits directly in `ccd-cli`. Kwame changes his script to install the downloaded `claude` file under the version number as its file name. Both numbers come from the Claude Desktop release notes for the release that the devices run.